### What is that `loop:` prefix doing before `for await`?

**Asker:** Claude Managed Agents event loops in TypeScript start with `loop: for await`. Typo? Can I delete it?

**Reply:** Keep it; it's a statement label. The loop body is a `switch (event.type)`, and a bare `break` inside a `switch` leaves only the `switch`, after which `for await` moves on to the next event. `break loop;` names the outer loop and ends it.

```typescript
const stream = await client.beta.sessions.events.stream(session.id);

loop: for await (const event of stream) {
  switch (event.type) {
    case "session.status_idle":
      if (event.stop_reason.type !== "requires_action") {
        break loop; // leave the for await
      }
      break; // leave only the switch
  }
}
```

The labelled exit fires on a `session.status_idle` event whose stop reason isn't `requires_action`. With `requires_action` the session is waiting on your client, so reading continues.